# How to turn a 403 into a useful error message

When a caller lacks a route's IAM permission, Claude Models on Google Cloud (Anthropic managed) answers with HTTP 403 from Google Cloud. A lookup table in your own code can tell the user which permission the route needs. This plain Python version, which uses no SDK, covers some agent and session routes:

```python
REQUIRED = {
    ("POST", "/v1/agents"): "agents.create",
    ("GET", "/v1/agents"): "agents.list",
    ("GET", "/v1/agents/{agent_id}"): "agents.get",
    ("GET", "/v1/agents/{agent_id}/versions"): "agents.get",
    ("POST", "/v1/agents/{agent_id}"): "agents.update",
    ("POST", "/v1/sessions"): "sessions.create",
    ("GET", "/v1/sessions"): "sessions.list",
    ("POST", "/v1/sessions/{session_id}"): "sessions.update",
    ("POST", "/v1/sessions/{session_id}/events"): "sessions.update",
    ("DELETE", "/v1/sessions/{session_id}"): "sessions.delete",
}
```

Among the agent entries, `roles/claude.viewer` can call the three GET routes and no others.

To extend the table, keep to the six session permissions: `sessions.create`, `sessions.get`, `sessions.list`, `sessions.update`, `sessions.archive` and `sessions.delete`. Routes for events, resources and threads map to `get`, `update` or `archive`.

Add nine GET entries for `sessions.get`: `/v1/sessions/{session_id}` plus its `/events`, `/events/stream`, `/resources`, `/resources/{resource_id}`, `/threads`, `/threads/{thread_id}`, `/threads/{thread_id}/events` and `/threads/{thread_id}/stream` paths. Viewer holds this permission and can therefore read any session's complete event history.

Leave `sessions.create` with its single entry, `POST /v1/sessions`. Routes that add, change or remove a session resource belong to `sessions.update`, even the `DELETE` on `/v1/sessions/{session_id}/resources/{resource_id}`. For those entries, the message should suggest `roles/claude.user` or `roles/claude.admin`, the only predefined roles that hold `sessions.update`.